**Keeping quoted skill text out of your telemetry backend (Claude Desktop on 3P)**

Text from a user's skill or plugin can reach your backend even with content capture off. When skill scanning in Claude Desktop on third-party (3P) checks a skill or plugin for malicious content, the record sent to your OpenTelemetry collector says who the user is, names the skill or plugin, and gives the result. If the model that ran the scan wrote a summary, the record carries that too, and it may quote the scanned files. The fix belongs in the collector: configure it to drop the `scan_summary` attribute.